"Accessing Claude with the API" is the section where learners start for the fundamentals in the Claude Academy course "Claude on Google Cloud". It covers five topics: API authentication, basic requests, conversation management, system prompts and structured output generation. The course as a whole is about working with Anthropic models through Google Cloud's Agent Platform.